**Can a cleanup of app settings break billing for all customers?**

*We turned off operator-only authentication last month. A colleague wants to clear the app's default workspace and maybe switch off **Offline access**. Harmless, surely?*

Either change would cause an outage. Operator-only authentication is the Linked billing default in which your operator service account bills customers without their tokens. With it off, each customer's requests need a valid access token, which lasts at most 1 hour. Clearing the default workspace or turning off **Offline access** stops refreshes, so every customer's requests fail as their tokens expire.

A smaller version of this risk applies per customer: lose one refresh token, and you can't bill that customer until they link again. Linked billing is part of the Claude Platform OAuth beta.